**Getting the participant identifier code**

To obtain the participant identifier code from the Zoom Conference Room Connector API, an integration sends `GET /crc/participant_identifier_code`. The Zoom plugin for Claude, found in Anthropic's knowledge-work-plugins repository, records the operation in its `crc.md` reference with the summary "Get participant identifier code" and the operation ID `get_participant_identifier_code`. No other operation shares its tag, which is named Participant.